A commission or a fee on a TurboOffice real estate deal may need adjusting, a buy deal or listing may need to sit on a different pricing plan, or the listing or engagement period may need to run longer or end sooner. All of these requests concern a deal's pricing or its agreement's period. Claude's Turbooffice plugin groups them under a single skill, which is called agreement-terms.